Entering any breakout room, chosen by its ID, is possible in the Zoom Windows Meeting SDK for a user who holds the Assistant role. Co-hosts are the ones who typically receive it, the Zoom plugin's breakout rooms example says. Entry uses `JoinBO(roomId)` and exit from the current room uses `LeaveBO()`, with both calls reporting success as a bool. The two methods belong to the `IBOAssistant` interface.

```cpp
void LeaveCurrentRoom(IBOAssistant* assistant) {
    if (!assistant) return;

    bool success = assistant->LeaveBO();
    std::cout << "[BO] Leave room: " << (success ? "OK" : "FAILED") << std::endl;
}
```